Amara develops a Model Context Protocol (MCP) tool for a bike shop that reports how many units of a part are in stock. The answer is a single number, yet she assumed the schema describing the result had to be an object, like the one for the arguments.

MCP proposal SEP-2106 (created 2026-01-06, status Final) treats the two differently. A tool's `outputSchema`, which describes what the tool returns, accepts any valid JSON Schema 2020-12 object, including schemas that validate arrays, primitives or complex compositions. Unlike `inputSchema`, the argument schema, it has no `type: "object"` requirement, because tool outputs can be any valid JSON. Amara can declare:

```json
"outputSchema": { "type": "integer" }
```

Her `inputSchema` must still say `type: "object"`. SEP-2106 is kept as a historical record, so she confirms the rule in the current MCP specification and its changelog.